**Q: Why so many checks per grant? We trust the self-hosted Claude Managed Agents deployment's signature already.**

A valid signature doesn't tell you that the request is one you should allow. The deployment's users create the agents, and they choose the MCP server, the scope, and the tenant (`aud_tenant`). Your authorization server therefore runs every check on each request that carries a workload authorization grant, the signed JWT traded for an access token.

Beyond the signature, `typ`, `aud`, `exp`, and `jti`, that means confirming that `iss` and `agent_id` name an agent that the operator listed for you, that the agent can use the MCP server in `resource`, and that it can have the requested `scope`, or your default if none was requested.